**I don't use Claude Code in a terminal. How do I add security-guidance in VS Code or the desktop app?**

*Every walkthrough I find says to run `claude` and type a slash command, but I live in VS Code and sometimes the Claude desktop app.*

Those walkthroughs describe the terminal route, and installation differs on the surfaces you use. In the VS Code extension, install the security-guidance plugin from the **Manage plugins** dialog. In a local session of the Claude desktop app, follow Claude Code's plugin install instructions for the Desktop app. That covers local desktop sessions only. An SSH session in the desktop app is handled separately: there you install the plugin on the remote machine.